**What you must know before changing a mounted repository's token**

An update has to name the particular repository resource it applies to, since a Claude Managed Agents (beta) session can mount several GitHub repositories. You can store that identifier from the session creation response, or request it later with `GET /v1/sessions/{session_id}/resources`. Either route yields the resource's `id` field, which the C# and Go SDKs call `ID`.